While moving his team's GitLab pipeline over to AWS, backend developer Felipe wants to pin a particular Claude model. A colleague's note shows a name starting with `us.anthropic.`, and Felipe is tempted to trim that opening part off as a typo.

He should keep it. Claude model IDs for Amazon Bedrock include region-specific prefixes, and this is an example of a complete ID:

```text
us.anthropic.claude-sonnet-4-6
```

In Claude Code GitLab CI/CD, the beta integration maintained by GitLab that runs Claude Code in pipeline jobs, he passes the desired model through the job configuration or the prompt, if his workflow supports it. The AWS account must also have Amazon Bedrock access to that model, which he requests when enabling Amazon Bedrock, and the job's `AWS_REGION` variable names the Amazon Bedrock region, for example `us-west-2`.